**Q: Code Review comments on our lockfiles and repeats what the linter already says. I'd also like it to go easier on `scripts/` without ignoring that folder entirely. Possible?**

Both are handled in `REVIEW.md`, the review-only instructions for Claude Code's Code Review. List the paths and finding categories to skip. Common candidates are generated code, lockfiles, vendored dependencies, and whatever CI already enforces, like linting or spellcheck:

```markdown
## Do not report

- Anything CI already enforces: lint, formatting, type errors
- Generated files under `src/gen/` and any `*.lock` file
```

For paths that deserve some review but not full scrutiny, set a higher bar instead of skipping them: "in `scripts/`, only report if near-certain and severe." Some `REVIEW.md` instructions need the root file on a protected default branch.